**Question (assumes ordering is guaranteed):** My agent on `claude-opus-5-6` calls `fraud_check`, then `send_payment`. I just made `fraud_check` async. The order still protects me, right?

**Answer:** No. With async tools on the Claude Messages API, you answer `fraud_check` immediately with a `tool_result` whose `status` is `"running"`, and Claude keeps working while the check runs. On `claude-opus-5-6`, as on any model that you use async tools with, the `send_payment` call can arrive before the check has passed. The same holds for deploys and refunds that wait on an approval.

Your main safeguard is your own code. Make the payment handler enforce the check itself, and don't depend on Claude's reading of a tool result to hold the step back.